The Spotify plugin, listed in the Claude marketplace on claude.com, brings Spotify into Claude conversations. Its stated purpose is to help people discover music, podcasts and audiobooks, with recommendations personalized to the person asking. The listing carries the tagline "Music and podcast recommendations, just for you." and describes the recommendations as "uniquely you."